**Why an approval count can drop after a push**

Approvals that a pull request already collected can stop counting once a new push changes the diff, so the status shown on GitHub may differ from what it was before the push. The status can also move when someone approves. Both a push and an approval are events that lead to a fresh evaluation by Claude Approvals, and any evaluation can give the **Claude Approvals** check a different title, the status text shown beside its name.